When a tenant administrator saves a value on the Claude for Government Config page, the levels underneath begin from that value. The same inheritance holds at every step. Resolution begins with the Anthropic default, moves to the tenant, then to tenant-wide group settings, then to the organization, and finishes with organization group settings. Every Config setting passes through these five levels, which together are called the chain.